**Operator's guide: three ways to say no in a Claude Managed Agents session**

A person supervising a multiagent session in Claude Managed Agents (beta) can refuse at three scales. Pick the smallest that fits.

**Refuse one tool call.** Approval requests from subagents show up on the session stream. Calls paused under `always_ask`, or under `auto` with no determination, are cross-posted to the primary thread with `session_thread_id` naming the subagent's thread. A Python console handles them for each tool-use event like this:

```python
if event.evaluated_permission == "ask" and event.id not in confirmed:
    confirmation = {
        "type": "user.tool_confirmation",
        "tool_use_id": event.id,
        "result": "allow" if approve(event) else "deny",
    }
    client.beta.sessions.events.send(session.id, events=[confirmation])
    confirmed.add(event.id)
```

Here `approve()`, which you write, shows the call to the operator and returns the choice, or applies a rule of your own. It should deny when the console is unattended. The `confirmed` set remembers which ids were answered in this session. Do not queue prompts until the session goes idle. Async tool calls are answered at their own events, and calls from a dynamic workflow run's threads are answered as they come in, with no wait for a `requires_action` idle.

**Abandon one advisor consultation.** The advisor is the model the primary thread consults mid-turn. A `user.interrupt` that carries the advisor thread's `session_thread_id` drops only that consultation. The agent receives a generic notice, as it would if the consultation had failed, and its turn carries on.

**Halt everything.** A `user.interrupt` without `session_thread_id` stops the whole session, primary thread included. A consultation in progress gets no exemption: its thread is terminated and no advice is delivered.